**How to answer an `ask` outcome on a custom tool (Python SDK)**

In Claude Managed Agents, a beta feature, your application executes custom tools. When an `agent.custom_tool_use` event arrives with `evaluated_permission` equal to `ask`, the call needs your decision before anything runs.

1. Take the ID of the tool-use event.
2. Decide whether the call should go ahead.
3. Send a `user.tool_confirmation` event with that ID in `tool_use_id` and with `result` set to `"allow"` or `"deny"`.
4. Run the tool only if you sent `"allow"`, then send its result.

```python
client.beta.sessions.events.send(
    "sesn_011CZkZAtmR3yMPDzynEDxu7",
    events=[
        {
            "type": "user.tool_confirmation",
            "tool_use_id": "sevt_011CZkZbMpR8aS3Wtv5Yq2Ln",
            "result": "allow",
        },
    ],
)
```

One more condition applies at step 4. If the call closed before you got to run it, for example because the session was interrupted, skip it.

You don't have to write the run-or-skip logic by hand. The tool runners in Python SDK 2.16.0 and later act on each call's permission outcome for you, and the environment workers in those versions do the same. The matching minimums for other languages are TypeScript SDK 1.16.0 and Go SDK 2.17.0.

Step 3 stays with your application in every setup. A tool runner or environment worker does not send the confirmation for an `ask` call, so code like the request above is still needed when you use one.